Weighing which language model to put behind a research feature, a product lead at a legal-news startup looks for how another company made that choice. You.com, a research and productivity platform, selected Claude as a key AI model for its platform. Anthropic's customer story gives You.com's three reasons: Claude's advanced reasoning, its ability to handle complex tasks, and its natural tone. You.com also found Claude well-suited to productivity applications and to deep research scenarios, meaning work that requires analyzing large amounts of information. These are You.com's own assessments. Claude is one of several large language models that You.com offers, so the example shows a company naming a key model within a multi-model platform.